A length of 3,000-5,000 words across 8-12 pages is the target for an earnings update that opens with a one-page summary giving rating and price target. Detailed results analysis occupies pages 2-3, followed by key metrics and guidance (4-5), the updated investment thesis (6-7), valuation and estimates (8-10), and a hyperlinked list of sources. This layout is set by the earnings command in the equity-research plugin of Anthropic's anthropics/financial-services repository.